A learner on Claude Academy who wants a course about what AI can and cannot do, with a quiz and a badge at the end, can take "AI Capabilities and Limitations". The lessons number 13 in total. The Course Quiz follows them, and a completion badge is the final item listed in the outline.